A florist's PHP order page lets customers describe a bouquet in their own words. The developer has written an array listing the fields he wants back, but he does not know where it plugs into the call to Claude.

Structured outputs make Claude's reply follow a JSON schema, and the Claude PHP SDK carries a raw schema in two layers. The inner call, `JSONOutputFormat::with()`, takes the array as `schema:`. The outer call, `OutputConfig::with()`, takes the inner result as `format:`. Both classes are imported from `Anthropic\Messages`.

```php
use Anthropic\Messages\OutputConfig;
use Anthropic\Messages\JSONOutputFormat;

$config = OutputConfig::with(format: JSONOutputFormat::with(schema: [
    'type' => 'object',
    'properties' => [
        'flower' => ['type' => 'string'],
        'include_card' => ['type' => 'boolean'],
    ],
    'required' => ['flower', 'include_card'],
    'additionalProperties' => false,
]));
```

He passes `$config` as the `outputConfig:` argument of `$client->messages->create()`, with a supported model such as `claude-opus-5-6`. Each object in the schema needs `'additionalProperties' => false`.